`response_inclusion` came with two Claude API tool versions supported from June 11, 2026: `web_search_20260318` for the web search tool and `web_fetch_20260318` for the web fetch tool. Its job was to drop result blocks that had already been consumed from the API response. The parameter was intended for agentic workflows, and using these tool versions required no beta header.